Would a designed binder get in the way of the target's natural partner? To estimate that, the natural partner's complex is laid over each predicted design complex, and both the steric clash with the partner and the share of the partner's footprint covered are reported. Clash is the stronger signal; overlap of footprints on its own carries less weight. The outcome is written as "predicted blocker: yes/no", and the procedure is check A5, the function/epitope test by superposition, in Anthropic's binder-gauntlet skill for validating de novo protein binders.